When all work passes through a central component, such as the lead agent in an orchestrator system or the router in a message bus, that component's failure brings the whole multi-agent system to a stop. A design without that intermediary behaves differently: one agent can go down while the rest keep using a common store. Anthropic's April 10, 2026 post on coordination patterns credits this elimination of the coordinator as a single point of failure to shared state.